Users of a home gardening coach complain that each new chat starts from zero. They retype their climate, their soil type, and which tomatoes failed last year. The developer's stopgap is to paste a hand-written profile at the top of every conversation, and it goes stale quickly.

The memory tool on Claude Platform suits this product, because it enables Claude to store information and consult it across conversations. Details noted in a spring chat about seedlings can be looked up again in a separate summer chat about pests. The memory tool launched in beta on September 29, 2025. Since February 17, 2026, it no longer requires a beta header, the opt-in value that requests send for beta features, so the gardening coach can adopt the memory tool without adding one.